**Q: We just moved onto a Claude Team plan. When I close a chat, is it gone, or does Claude keep it somewhere I can get back to?**

You can get back to it. On the Claude Team plan, and equally on the Claude Enterprise plan, your prompts and conversations are maintained in the product, and the purpose of keeping them is to let you view your conversation history there. If there's a chat you no longer want listed, you can delete it, which removes it from your visible history. Note that this in-product history is separate from what Anthropic holds elsewhere: Anthropic retains Team and Enterprise data in its backend systems too, under retention terms covered in another Anthropic Privacy Center article.